A developer maintains a Rails app for a bicycle repair shop and wants an AI agent to work through the backlog of service requests. The whole codebase is Ruby, and she would rather not write raw HTTP calls or add a service in a second language.

Claude Managed Agents can be driven from Ruby through Anthropic's Ruby SDK, which is published as a gem named `anthropic`. She installs it with one command:

```bash
gem install anthropic
```

Her code then loads the library under the same name and builds a client:

```ruby
require "anthropic"

client = Anthropic::Client.new
```

That client exposes the Managed Agents calls under its `beta` namespace, including `client.beta.environments.create`, `client.beta.agents.create` and `client.beta.sessions.create`. The name `anthropic` appears in both steps: `gem install anthropic` puts the SDK on the machine, and `require "anthropic"` makes `Anthropic::Client` available to the program.